"Extracts text from PDF files. Use when the user asks for the text of a PDF." This short example tells Claude what an Agent Skill does and when it applies, and it includes a specific key term, PDF. It is also valid, because it is non-empty, far below 1,024 characters and free of XML tags. Leaving it blank, exceeding that length or adding XML tags would break the validation rules. Text of this kind belongs in `description`, a field that the YAML frontmatter of `SKILL.md`, the Skill's main file, requires.